The customer-inquiry-intake skill in the Claude for Manufacturing plugin sets a firm limit on tolerances when extracting a request for quotation (RFQ). Its wording to Claude is "Never infer a tolerance from a drawing", and the ban extends to a photograph of a drawing. The skill pairs this with a rule on its `specs` field: an entry there that has no source reference is not permitted.